**Q: A colleague says self-hosting makes Managed Agents ZDR-eligible across the board, so transcripts clean themselves up. True?**

That overstates a narrow exception. Claude Managed Agents, a beta feature that uses the header `managed-agents-2026-04-01`, is not eligible for zero data retention (ZDR). The single exception is self-hosted Managed Agents under Legacy ZDR, so it names two conditions: self-hosting and Legacy ZDR.

As for cleanup, sessions are stateful resources, and their transcripts persist until you delete them. A session that completes its work goes `idle` and keeps its transcript. If you want a transcript gone, deleting it is a step you have to take yourself.